**Before I edit our lockfile: can I list from the terminal which releases of the `anthropic` Python package really exist?**

You have two ways to list published releases of the `anthropic` Python SDK. With pip:

```bash
pip index versions anthropic
```

Or fetch the PyPI metadata and read the `releases` keys in the JSON:

```bash
curl -s https://pypi.org/pypi/anthropic/json
```

Do this before writing a pin, so that you never commit a requirement nobody can install. For a 0.x to 1.x upgrade, choose the newest 1.x in the list. If no 1.x release appears, stop and don't write the pin. If you have no network and can't check, use `>=1,<2` and record that the pin is unverified.